`webinar:read:list_tracking_sources` is the granular OAuth scope for Zoom's Get webinar tracking sources endpoint, according to the granular-scopes reference in the Zoom plugin from Anthropic's knowledge-work-plugins repository. The same file assigns `webinar:read:token` to Get webinar's token and `webinar:write:invite_links` to Create webinar's invite links. Each of the three scopes is also listed with `:admin` and `:master` variants, for example `webinar:read:token:master`.